**One parser for Claude Tag channels and workspaces**

Code that parses Slack channel objects from the beta Claude Tag API (Claude Enterprise only) meets the same fields on workspace objects: IDs, settings and the settings' sources, and the times of setup and last change. Expect `channel_id` inside `slack` only for a channel, alongside `workspace_id`, because a workspace's `slack` contains `workspace_id` alone. The `type` field tells you which you have: `slack_channel`, described by the schema `beta_claude_tag_slack_channel`, or `slack_workspace`, described by `beta_claude_tag_slack_workspace`.